**Q: A coworker says Claude Code now sends our API keys along with its usage metrics. Is that right?**

No, the keys themselves are never included. Claude Code 2.1.359 (January 5, 2027) added a count to usage metrics: how many API keys and private keys of each kind appear in prompts and in what Claude reads. The metric holds numbers per kind of key, not their values. The stated purpose is to learn how keys could be hidden from Claude without breaking your work.

You can opt out by setting `DISABLE_TELEMETRY=1`, for example when you start a session:

```bash
DISABLE_TELEMETRY=1 claude
```